The scope of `--transform` on a list endpoint of the Anthropic CLI (`ant`) depends on the output format. Normally its GJSON path is evaluated against every item separately, so the command below selects `id`, `name` and `model` from each agent. With `--format raw`, the path is evaluated against the whole page instead. In the interactive `explore` view, lists ignore the flag altogether.

```sh
ant beta:agents list --transform '{id,name,model}' --format jsonl
```